**Counting Cowork, chat, and terminal usage for Claude Enterprise**

Usage from Cowork, from text chats in Claude, and from Claude Code in the terminal is among what `/v1/organizations/usage_report/messages` omits. That endpoint and `/v1/organizations/cost_report` are closed to Claude Enterprise organizations in any case. A report that includes those products, and may therefore show larger totals, comes from the beta Usage and Cost Analytics API. When porting an integration that used an Analytics API key, expect `api_key_id` and `workspace_id` to be `null` in its rows.